Not every end customer's name can be passed along when you register them through the Claude API's `POST /v1/user_profiles`. Where it can, send the real-world name in `name`, preferring a company's legal name if you know it. Where it can't, omit that field and supply a hash of the name, computed on your side. The field that accepts the hash is `name_hash`, inside the user profile's `external_user_details` object.